**Worked example: predicting four calls from a limited sandbox**

A company owns two Claude organizations, here called Main and Labs. Main runs a Claude Managed Agents session (beta, header `managed-agents-2026-04-01`) in a cloud sandbox with `limited` networking, and the sandbox can reach `api.anthropic.com`. Labs is not one of Main's trusted organizations. The task is to predict how the Claude API's limited-sandbox restrictions treat four calls, once their errors apply.

Begin by classifying the keys. Main is the session's organization, and that label covers every workspace in Main. Labs counts as another organization, even though the same company owns both.

Next, look at each action, since the result depends on both the action and the key's owner.

| Call from sandbox code | Key owner | Result |
| --- | --- | --- |
| Read a session | Main | Not affected |
| Read a session | Labs | Fails |
| Delete a memory store | Main | Fails |
| Delete a memory store | Labs | Fails |

The two actions illustrate the two kinds of restriction. Reading a session is sensitive to ownership: it fails only with another organization's key. Deleting a memory store fails with a key from any organization, Main included. A restricted call comes back as a 400, 403, or 404 error.

A follow-up question is whether the agent loses its memory store because of the last two rows. It does not. The memory store restrictions cover only Claude API calls, so a store mounted in the sandbox continues to work. To keep the deletion working, the company makes that API call from outside the sandbox.